A school librarian keeps hearing colleagues say that staff need to become "good with AI", but nobody can tell her what that means or why it deserves time on the training calendar. She wants an introduction that addresses those two questions before anyone talks about tools.

Claude Academy has a lesson aimed at exactly that. The course "AI Fluency: Framework & Foundations" includes a lesson titled "Why do we need AI Fluency?", built around a video that explores what being "fluent" with AI really means and why it matters. The librarian can open it at https://academy.claude.com/courses/ai-fluency-framework-foundations/why-do-we-need-ai-fluency. The video presents AI Fluency as the practical skills, knowledge, insights and values behind effective, efficient, ethical and safe interaction with AI systems, and it introduces three ways of engaging with AI: Automation, Augmentation and Agency.